**Status lookup table for the Claude API Ruby SDK**

Given a status number, this table shows what to rescue from the `Anthropic::Errors` module.

| Status | Class |
| --- | --- |
| 400 | `BadRequestError` |
| 401 | `AuthenticationError` |
| 403 | `PermissionDeniedError` |
| 404 | `NotFoundError` |
| 409 | `ConflictError` |
| 413 | `ContentTooLargeError` |
| 422 | `UnprocessableEntityError` |
| 429 | `RateLimitError` |
| 504 | `GatewayTimeoutError` |
| 529 | `OverloadedError` |
| any 5xx | `InternalServerError` |

To react to one error code rather than a whole status, rescue the class made for that code. The spend-limit one is written `Anthropic::EnforcedSpendLimitReachedError`, with no `Errors` in its path.